Tax season is ending, and a bookkeeping app wants to shut the door on its seasonal filing-checklist agent. Some users are still midway through conversations, and the team also wonders whether it can reopen the same agent next spring.

Archiving in Claude Managed Agents (beta) handles the first concern and rules out the second. An archived agent is read-only. Sessions that already exist continue to run, so users in the middle of a checklist are not cut off, but new sessions cannot reference the agent.

The step cannot be undone, and the API rejects updates to an archived agent. Bringing the checklist back next year would mean creating another agent and referencing its ID when starting sessions. Before archiving, the app should also stop starting sessions with the old agent's ID, since those can no longer reference it.